Cache bypass is the web fetch feature that makes the Claude API retrieve fresh content for a URL instead of returning a cached copy. It is switched on with `"use_cache": false` and requires tool version `web_fetch_20260309` or later, including `web_fetch_20260318`. Skipping the cache adds latency. Microsoft Foundry deployments hosted on Azure support only `web_fetch_20250910` and therefore lack the feature.

```json
{
  "tools": [
    {
      "type": "web_fetch_20260309",
      "name": "web_fetch",
      "use_cache": false
    }
  ]
}
```